**Three tightened defaults in Claude Code 2.1.90**

DNS cache privacy is why Claude Code 2.1.90 no longer auto-allows two commands, `ipconfig /displaydns` and `Get-DnsClientCache`. In acceptEdits mode, the release extended directory protection to one more folder, `.husky`. Sessions that were started by SDK invocations or with `claude -p` also dropped out of one list in that version: the picker shown by `--resume`.